**How outside text can reach an agent's tools**

A support ticket, an email, an upload or a webpage can contain instructions aimed at the agent reading it. So can search results, repository files, MCP server results, relayed end-user messages and custom tool results with outside text. On Claude Managed Agents (beta), the risk depends on what the agent holds: `bash`, `write`, `edit`, the web tools `web_fetch` and `web_search`, MCP or custom tools that write or send data, or anything using a credential. Text that people outside your team can write is called untrusted input, and the tools it might invoke are called powerful tools.